Pinning an Agent Skill means setting `version` to a specific version in Claude API requests, and production deployments should always do it. When `version` is omitted, the request uses the latest version of the Skill. That default carries a risk in production: anyone in the workspace who uploads a new version immediately changes what production agents run. With a pinned value, production requests keep using the chosen version after newer ones are uploaded.